An organization running a third-party (3P) deployment of Claude Desktop may want its model provider to receive a tag as a request header, or may want people to tag chats and Code sessions outside projects. The first is done with `header` and the second with `chatsAndSessions`. Both came with v19.28495.1 on 2026-12-15, the release that also extended tags to SSH and WSL sessions. They belong to the `usageTags` setting, which is in beta.